**If I run `/litigation-legal:matter-workspace list`, will it tell me which matter I'm currently working in? I assume so but want to be sure.**

Yes. The `list` subcommand of the `matter-workspace` skill, in Anthropic's litigation-legal plugin, enumerates the `matter.md` files that match `matters/*/matter.md` under `~/.claude/plugins/config/claude-for-legal/litigation-legal/`. From those files Claude prints a table of matters showing each one's status, and the active matter is marked in that table. No slug is needed, since the command covers every matter folder rather than a single one. It's a quick way to check where you stand before switching to another matter.